One glance versus a lost job is the trade-off behind how borderline leads get sorted. Marking a merely qualified lead as hot (routed to a human now) wastes only a look from the owner, but downgrading a hot lead to qualified (reply and book) may lose the work. For that reason Claude is told to choose the more attentive of two buckets whenever it is undecided, a rule set by the speed-to-lead skill in Anthropic's Small Business plugin.